**Briefing: the Stewdio plugin for Claude**

Stewdio is a plugin listed in the Claude marketplace. It is meant for producing motion graphics, brand assets and animations, and its listing sums it up in one line: "Create motion graphics, brand assets, and animations by describing them to Claude, then refine them in Stewdio's visual editor."

That line describes work in two stages. First, the user tells Claude what they want to make. Second, the user takes the result into Stewdio's visual editor and adjusts it directly.

The listing says Stewdio is for designing and editing motion graphics and visual assets, and it names four kinds of output:

- product launch animations
- feature explainers
- animated UI demos
- brand assets

For the editing stage, the listing claims "precise control" over colors, typography, layout, animation timing "and much more." It also says that users can preview their work while they edit it.

A caution comes with the entry. Users are told to rely only on plugins from developers they trust. The stated reason is that Anthropic does not control which tools developers make available, and it cannot verify that those tools will work as intended or that they won't change. The capabilities above are therefore the listing's description of Stewdio, and the decision to add the plugin rests on the user's trust in its developer.